**Q: We're a small team and I'm pretty new to payroll tooling. If we add Check to Claude, what kinds of everyday jobs is it actually meant for?**

The Claude marketplace listing for Check, a US payroll infrastructure platform, names five uses for its server. You can onboard businesses and workers, and you can run and approve payrolls. It also generates audit and census reports and configures benefits and deductions. The fifth use is creating embeddable component links, which ties in with the embedded UI components that the server manages. These jobs go through the Check Payroll API, which the server connects to Claude.